Claude Desktop app installation is one of the planning steps in an enterprise Claude Cowork rollout. Admins decide between two approaches: pushing the app via MDM, or having users self-install it. They also plan communications so that users know to install the app before launch day. The app matters because Claude Cowork needs it for work on local files, desktop applications, or the browser.